Error logs that omit the request ID, or that pass the request body, headers or any user-supplied payload, can be caught by a short Claude Code skill used when a diff touches error handling or logging. Claude is told to examine each log call on an error path, and the final instruction reads:

```
Report each violation with file:line, then fix it: add the request ID
where it's missing and strip the payload from the log call.
```

With allowed-tools set to [Read, Edit, Grep], this is the example that Delba de Oliveira's July 22, 2026 article named verify-log-hygiene.